# Choosing an MCP server configuration in the Python Agent SDK

The Python Agent SDK (`claude-agent-sdk`) describes an MCP server with `McpServerConfig`, a union of four `TypedDict` shapes:

```python
McpServerConfig = (
    McpStdioServerConfig | McpSSEServerConfig | McpHttpServerConfig | McpSdkServerConfig
)
```

Pick the variant by asking what you have that identifies the server.

**You have a command.** Use `McpStdioServerConfig`. Only `command`, a string, is required. You can add `args`, a list of strings, and `env`, a dict that maps strings to strings. The `type` key takes the value `"stdio"`, and you may leave it out, because it is optional for backwards compatibility.

**You have a URL.** Use `McpSSEServerConfig` for the SSE transport or `McpHttpServerConfig` for the HTTP transport. Both need a `url` string and an explicit `type`, which is `"sse"` or `"http"`. Both accept an optional `headers` dict of string values.

**The server runs inside your Python process.** Use `McpSdkServerConfig`, whose keys are `type` (`"sdk"`), `name` and `instance`, the MCP Server instance. The function `create_sdk_mcp_server()` creates this configuration for you.

| Variant | `type` value | Required keys | Optional keys |
| :- | :- | :- | :- |
| `McpStdioServerConfig` | `"stdio"` | `command` | `type`, `args`, `env` |
| `McpSSEServerConfig` | `"sse"` | `type`, `url` | `headers` |
| `McpHttpServerConfig` | `"http"` | `type`, `url` | `headers` |
| `McpSdkServerConfig` | `"sdk"` | `type`, `name`, `instance` | none |

The smallest valid dicts for the three variants that do not hold a server object look like this:

```python
stdio_server = {"command": "python"}
sse_server = {"type": "sse", "url": "https://example.com/sse"}
http_server = {"type": "http", "url": "https://example.com/mcp"}
```